**Worked example: a sales call summarized by crm-autopilot**

The crm-autopilot skill in Anthropic's small-business plugin calls the recorded sales call transcript its highest-value input. Its standing-mode guide, which covers the skill's scheduled sweep, has Claude extract seven fields from each one:

- Next step: what was agreed and by when, usually said in the last two minutes
- Owner of the next step: the business owner or the customer
- Budget signal: any number mentioned, even in passing
- Timeline
- Objection: what the customer pushed back on
- Other people named
- Competitor mentioned

The guide's sample summary reads:

```
Call summary — Ridgeline, Jul 27, 34 min

Dana confirmed all six buildings, wants one plan not per-building. Budget
signal: "we paid around 8 last time" (that was 2 units, not 6).

Objection, her words: "the part I can't sell upstairs is another vendor
changeover — last one was a mess."

Next step: Ray sends the proposal by Wed. Dana loops in Priya (facilities
director, wasn't on the call) before they decide.
```

Dana's objection appears in her own words because the skill requires a verbatim quote. The objection is often the most useful field, and a paraphrase such as "Had concerns about implementation" loses the specific problem the owner could solve. Priya is recorded because, according to the guide, anyone named who wasn't on the call is usually a decision-maker.

The skill asks for a summary of three to five lines. The transcript stays available, but the summary is what gets read. Everything in the Ridgeline sample either changes what the owner does next or explains why the deal might not close, which is the standard the skill sets.